Amara, a financial analyst, receives an export of caps and spending from her engineering team. The numbers arrive as plain strings, and she has to know what money they are in before putting them into a budget.

The export came from `anthropic_effective_spend_limits`, a data source in the public-beta Anthropic Terraform provider. Each row in its `items` list has a `currency` attribute holding the ISO 4217 code of the organization's billing currency. That code is the unit for both money fields on the row: `amount`, the effective limit, and `period_to_date_spend`, the member's spend so far in the current period.

Both values are expressed in the currency's minor unit, which is cents when `currency` is USD. Amara asks the engineers to include `currency` in the export and labels both columns from it.